How can a client know whether a 503 from the Compliance API local session endpoints concerns the index, the transcript content, retention settings, or session tags? It has to read the message. The phrases `index is temporarily unavailable`, `Captured content`, `retention overrides` and `tags of one or more sessions` each identify one condition for these sessions, which run on users' machines. Matching on message text is the exception in the Compliance API, and it is needed here because all four responses share the same `error.type`, `overloaded_error`.